The Drata plugin in the Claude marketplace lists 24 tools. Every tool name begins with the prefix `Drata_`, followed by a verb and the kind of record involved, as in `Drata_createRisk` or `Drata_listPolicies`. The verbs are create, delete, get, list and lookup, so the tools create, delete, get, list or look up records in the Drata platform.